An Enterprise organization can decide role by role whether members set to "Custom" may chat with Claude on web, desktop, and mobile, run code and produce files during a conversation, use memory across conversations, or use web search while chatting. These choices apply to features that are already on for the organization. In a custom role, the matching capabilities are named Chat, Code execution and file creation, Memory, and Web search, respectively.